# What to log when a Security posture request fails

A log line that holds only the HTTP status is too thin for the Compliance API's Security posture endpoint (`GET /v1/compliance/organizations/{organization_id}/security_posture`), because one status can stand for several situations. This Python helper extracts the rest from the parsed error body.

```python
def failure_record(organization_id, status, body, retry_after):
    error = body.get("error") or {}
    details = error.get("details") or {}
    return {
        "organization_id": organization_id,
        "status": status,
        "type": error.get("type"),
        "message": error.get("message"),
        "error_code": details.get("error_code"),
        "retry_after": retry_after,
    }
```

**`message` separates two rate limits.** A 429 `rate_limit_error` arises when the shared Compliance API limit is spent or when this endpoint's own, lower limit is. The message says which, and in both cases the client waits for `retry-after`.

**`error_code` separates two kinds of 503.** The value `posture_evaluation_failed`, on an `overloaded_error`, means that the result could not be produced, and the client retries after `retry-after`. A 503 that lacks a code is a temporary failure, as is a 504 `timeout_error`, and both take exponential backoff.

**`organization_id` shows recurrence.** If `posture_evaluation_failed` returns for the same organization on later runs, contact Anthropic support, once.

**Nothing in the body separates 404s.** Every 404 `not_found_error` looks alike, even for a path that does not exist, so the logged ID is the main lead. It may not be a UUID, or it may name a missing, deleted or parent organization, one under another parent, or one outside a single-organization key's coverage. A correct ID can still get a 404 when the organization is not on Claude Enterprise, has no Security posture (as with Claude Console), has the page turned off, or is not served by the endpoint. A failed availability check also gives 404, and a later request can succeed. Avoid an immediate retry, and never log the organization as having no failed controls.